**Q: My upstream only pushes messages over a WebSocket. There's no history to query, so what would my MCP check function even do?**

You leave it out. A check function looks for changes since a cursor, which has no meaning for a push-only upstream without a cursor-addressable change feed. For events that arrive by webhook, WebSocket, message bus or similar, the non-normative SDK guidance in SEP-3415, the MCP Events Extension (created 2026-10-05), has you declare the event with `emit_only=True`. In Python:

```python
@server.event(
    name="incident.created",
    description="Fires when a new PagerDuty incident is created",
    emit_only=True,
    input_schema={ ... },
    payload_schema={ ... },
)
class IncidentCreated:
    pass
```

Call `server.emit()` for each upstream event. Poll is served from the SDK's in-memory ring buffer of emitted events. A server restart invalidates its cursors, and events from the downtime cannot be recovered.